An engineering director at a publishing firm wants Claude Code to follow the same house conventions for every developer. So far she has been pasting one paragraph into the CLAUDE.md instruction file of dozens of repositories. Meanwhile Oskar, who works in a large monorepo, keeps getting another team's instruction file loaded into his sessions.

Two similarly named Claude Code settings address these opposite problems. For the director, `claudeMd` injects organization-wide CLAUDE.md instructions. It works only in managed settings, the configuration the organization deploys, so a developer cannot set it from a personal or project file.

Oskar's fix is `claudeMdExcludes`, which skips specific CLAUDE.md files when memory loads. That key can go in any settings file, so he can choose `.claude/settings.local.json`, `.claude/settings.json`, or `~/.claude/settings.json`; an administrator can also place it in managed settings.